A Go microservice that writes parcel-locker notifications has always told Claude not to reason first. While planning a move to Claude Opus 5.6, the developer guesses that the old switch might still be accepted if the model is dialed down to its cheapest level.

It isn't. Claude Opus 5.6 returns a 400 error for this setting at every level of the effort parameter, `low` included:

```
thinking: {"type": "disabled"}
```

Adaptive thinking is always on for this model. A request migrated from an earlier model that ran with thinking off should omit the `thinking` field altogether; in the Go and C# SDKs that field is spelled `Thinking`. With the field removed, effort (`output_config.effort` in the Messages API) is the main control for how much Claude Opus 5.6 thinks and what each notification costs.